# Five mistaken beliefs about the current Claude models

**"Reading images takes the most expensive model."** Image input is shared across the lineup. Claude Fable 5.2, Claude Opus 5.6, Claude Sonnet 5.6 and Claude Haiku 5.5 each take text and images in and return text. Multilingual capabilities and tool use are likewise common to all four.

**"The fastest model and the most balanced model are the same one."** They are two models. Claude Haiku 5.5, requested as `claude-haiku-5-5`, is the fastest and is meant for tasks with high volume and sensitivity to latency. Claude Sonnet 5.6, requested as `claude-sonnet-5-6`, is positioned for everyday tasks and offers the best combination of speed and intelligence.

**"Claude Haiku 5.5 always costs $0.10 and $0.50."** Those are starting prices: from $0.10 per million input tokens and from $0.50 per million output tokens. A budget should treat them as a floor.

**"Input and output tokens are billed alike."** Output carries the higher rate. Claude Sonnet 5.6 charges $2 per million tokens in and $10 per million tokens out. Claude Fable 5.2 charges $8 in and $40 out, four times the Claude Sonnet 5.6 figures.

**"The most capable model is the right default, with nothing to check first."** Claude Fable 5.2 (`claude-fable-5-2`) is indeed the most capable Claude model, but its purpose is demanding reasoning and long-horizon agentic work, and Claude Opus 5.6 is the starting point for most workloads. There is also a prerequisite for some teams: if the organization uses zero data retention, it should look at the data retention requirements before selecting Claude Fable 5.2 or Claude Opus 5.6.